`CLAUDE_CODE_AUTO_MODE_SERVER=0` and `CLAUDE_CODE_DISABLE_EXPERIMENTAL_BETAS=1` are two variables that can each turn off the server's auto mode checks in Claude Code. The `0` value doesn't stop the approval prompts or denials that occur behind a gateway. Before February 16, 2027, setting `CLAUDE_CODE_DISABLE_EXPERIMENTAL_BETAS=1` while `CLAUDE_CODE_AUTO_MODE_SERVER` is unset turns the server's checks off, apart from the exceptions described in Claude Code's documentation on disabling pre-release capabilities.